**Off by a few cases is still a stop**

A plan for hill-climbing a Claude-powered app was signed off at 50 eval cases, and the dry run comes back with 53. Logging a warning and carrying on is the wrong reaction; any difference in case count halts the pass. The discrepancy is visible only because the runner reports, ahead of the pass, the case count, reps, model and estimated cost that it actually arrived at. That report is known as the resolved scope.